An awarded bid ends up in a quote as a sourced outside-processing line, which the `quote-build` skill picks up during its cost buildup. Before that, bids are compared at step 12 of `supplier-quote-request`, the skill that also writes them at ingest (step 11) and writes the buyer's decision (step 13). In the claude-for-manufacturing plugin, these handoffs, used in chain 5 and in any sourcing event started by a quote, are governed by the supplier-bid contract.